**All I want back from Claude Fable 5.1 is a JSON object with the same fields each time. Do I need a dummy tool for that?**

Use structured outputs, the Claude Platform feature for getting a response in a fixed JSON shape, and leave `tool_choice` at `auto`. Forcing a placeholder tool would fail on this model anyway: Claude Fable 5.1 returns a 400 error when `tool_choice` has the type `tool` or `any`, as do Fable 5.2, Mythos 5.2 and 5.1, Opus 5.6 and 5.5, and Sonnet 5.6 and 5.5. Strict tool use is a neighboring feature with a different target. It makes the inputs of a tool call match the tool's schema, whereas your goal concerns the shape of the response itself.